An engineering manager at a logistics company wants to know whether her team's automated code review would have stopped the bugs that reached production last quarter. She has a list of those bugs but no way to connect them to the review setup.

On December 14, 2026, Anthropic announced `/eval-builder`, a command in beta in Claude Code that addresses this question. The command shows which of a team's past bugs `/code-review` would have caught, so that the team can tune the rules of `/code-review`.

The manager would run `/eval-builder` in Claude Code at the repository root and read the report of caught bugs. For the bugs that `/code-review` missed, her team can add a rule to `REVIEW.md` and rerun the eval. The beta is open to eligible Claude subscriptions, and running evals counts toward usage.